An unsupported model, a session for which async tools aren't offered, and a `null` value in the `async_tools` field are three distinct reasons that creating a session can fail in Claude Managed Agents, which is in beta. Because each returns HTTP 400, the status alone can't separate them. Look at the error code next: the model problem and the availability problem are the two that carry `async_tools_unsupported`, while the third is fixed by correcting the `null` in the request.